When one credential can create a webhook endpoint for a Claude API organization and another can't, the type of credential often explains it. In the organization webhooks beta, personal keys and service account keys scoped to the organization go only as far as the account's organization role allows. Tokens with the `org:admin` scope follow the role too, except those scoped to a non-default workspace, which can make no management requests at all. The credential able to make all endpoint management requests is the Admin API key.